**Q: What do I need before hooking Claude Code up to Microsoft Foundry? A colleague says the Azure CLI is mandatory.**

Your colleague is overstating it. Two things are required for Claude Code on Microsoft Foundry: an Azure subscription with access to Microsoft Foundry, and RBAC (role-based access control) permissions that let you create Microsoft Foundry resources and deployments. The Azure CLI is optional. Install and configure it only if you have no other mechanism for getting credentials. For example, signing in to Microsoft Entra ID on a local machine with `az login` uses the Azure CLI, while an API key is simply copied from the Microsoft Foundry portal.